The developability reference of Binder Gauntlet, Anthropic's binder design skill in anthropics/life-sciences, tells Claude to record four things for every chemical-liability hit. They are the position, the relative SASA (solvent-accessible surface area) from freesasa on the monomer model, the secondary structure from DSSP, and whether the hit lies in the designed interface. A hit counts as interface when any heavy atom is within 4–5 Å of the target in the complex model. The stated reason is that an NG in a buried helix core and an NG in an exposed interface loop are different risks.